If a Claude Tag session in Slack doesn't reflect freshly edited instructions, compare the session's start time with the time of the edit. A session that began beforehand isn't given the revised text; one that begins afterward is. This is the timing rule for updating the instructions of a Bundle, the named set of access that gives Claude a team's tools. It applies in the Claude Tag API, which is a beta open only to Claude Enterprise organizations.